**Our company resells Claude through Amazon Bedrock inside our product. Can our customers get Enterprise Frontier Safeguards through us, or is that only for companies that buy directly?**

They can get it through you. Enterprise Frontier Safeguards (EFS) keeps retained prompts and responses in storage that the customer controls, and a company in your position can offer it by becoming an EFS platform. In EFS terms, a platform is a company that serves Claude to its own customers through Amazon Bedrock, and those customers are called end customers. The offer extends to the models that EFS covers, so confirm that the Claude models your product uses are among them. You apply to become a platform first and then onboard each eligible end customer individually.